`truncated: true` tells a client of the MCP Events extension (SEP-3415, Final, created 2026-10-05) that older events were skipped. When the replay floor `now − maxAgeMs`, set by the client's optional `maxAgeMs`, moves past the supplied cursor, the server SHOULD set the flag on the first response: the poll result, `notifications/events/active`, or the webhook subscribe response. A server MAY also enforce a replay ceiling of its own, independent of `maxAgeMs`, and when it does so it MUST set the flag.